`commonroom_create_object` is the tool that the Common Room plugin's compose-outreach skill uses to save a target as a contact before enrollment. Enrolling someone in a sequence needs a Common Room contact ID. If the target came from web search or from Prospector data, the skill tells Claude to offer to save them with this tool first. This check is the first of the skill's five enrollment substeps.